**After Terraform registers a tunnel CA certificate with Anthropic, how do I identify it?**

The `anthropic_beta_tunnel_certificate` resource exposes two read-only String attributes for that. `id` is the certificate's unique identifier and is prefixed with `tcrt_`. `fingerprint` is the SHA-256 fingerprint of the certificate's DER encoding, written in lowercase hex. Both are values you read from the resource and never set yourself. The `tcrt_` prefix also tells a certificate ID apart from a tunnel ID, which has the form `tnl_...` and goes in the `tunnel_id` argument.